Jonas, operations lead at a small design agency, asked a freelancer to join the agency's Anthropic organization and then noticed a mistake in what he had sent. He searched his editor's autocomplete for a way to edit it and found nothing.

The Anthropic TypeScript SDK has no update method for organization invites. Two methods act on a single invite, and each takes only the invite's ID. `client.organization.invites.retrieve(inviteID)` reads it with GET /v1/organizations/invites/{invite_id} and returns an `OrganizationInvite`. `client.organization.invites.delete(inviteID)` sends DELETE to the same path and returns an `InviteDeleteResponse`. Jonas can check the faulty invite, delete it, and make a new one with `create`, which sends POST /v1/organizations/invites.

```ts
const invite = await client.organization.invites.retrieve(inviteID);
const deleted = await client.organization.invites.delete(inviteID);
const replacement = await client.organization.invites.create({ ...params });
```